**Q: Which Zoom plugin skill handles an app that runs inside the Zoom client?**

That is `zoom-apps-sdk`. The Query Routing Playbook, which belongs to the `zoom-general` skill of the partner-built Zoom plugin in Anthropic's knowledge-work-plugins repository, maps the signal "App runs inside Zoom client" to `zoom-apps-sdk`, the skill covering the in-client app model and APIs. Two similarly named skills serve other cases. Embedding full Zoom meetings or webinars routes to `zoom-meeting-sdk`, and building a custom video session experience routes to `zoom-video-sdk`. The signal that selects `zoom-apps-sdk` is where the app runs, namely within the Zoom client itself.